**A teammate insists the Claude API can only be reached through Anthropic's official SDKs. True?**

No. The Claude API accepts raw HTTP requests, so cURL works, as does any code that can send an HTTP request. Raw HTTP is the option in two cases: when you need the requests themselves rather than an SDK wrapper, and when your language has no official Anthropic SDK. You set the headers and write the JSON body yourself:

```bash
curl https://api.anthropic.com/v1/messages \
  -H "Content-Type: application/json" \
  -H "x-api-key: $ANTHROPIC_API_KEY" \
  -H "anthropic-version: 2026-10-21" \
  -d '{"model":"claude-opus-5-6","max_tokens":16000,"messages":[{"role":"user","content":"Hello"}]}'
```

This call expects your API key in the `ANTHROPIC_API_KEY` environment variable.